**Thousands of line items or a few short answers**

Expense data for a whole team can run to hundreds of kilobytes, while the useful part, the names of those over budget, fits in a few lines. Output that can be trimmed, totaled or condensed like this before Claude sees it is where programmatic tool calling earns its overhead. That Claude API feature has Claude's code call tools in a code execution container and needs `code_execution_20260120` or a later version. When an application makes only a handful of calls and each reply is brief, the container and script may cost more than they save, most of all in the opening turn.